Mateo, a platform engineer at an insurance software firm, realizes that a workspace was created months ago with the wrong encryption key ID. He edits the value in Terraform, and the plan fails.

In the Anthropic Terraform provider (public beta), two arguments of `anthropic_beta_workspace` cannot be changed once set: `external_key_id`, the ID of a customer-managed encryption key configuration, and `user_profile_id`, the ID of an attached user profile. A plan that changes either one fails. To use a different value, Mateo creates a new workspace as another `anthropic_beta_workspace` resource and moves over to it.

Referencing a value that is not known until apply does not get around this. Such a value, for example the `id` of a resource that the same plan creates, passes the plan. If it turns out to be different, the apply fails and the workspace stays as it is.